`allowed_hosts` under `limited` networking is the approach for a web-reading Claude Managed Agents job whose sites are known ahead of time: list them, and `web_search` and `web_fetch` reach those hosts only (the sandbox can reach them too). `unrestricted` networking covers the other case, where no list can be drawn up in advance. That mode grants full egress to the whole sandbox, so secrets and sensitive files should stay out of it. Present `unrestricted` to the user as an option along with this warning, and leave the choice to them.